**Q: We have a few Claude Code cloud sessions and a scheduled run in progress. If the Primary Owner applies the unified HIPAA configuration now, do they get killed and cut off from the network?**

No, they keep going. Sessions and scheduled runs that started before the unified HIPAA configuration is applied to your Claude Enterprise organization aren't stopped, and the same goes for ones that started just after. They can also keep the network access they had earlier. So although applying the configuration turns off network egress (unless an Owner accepted its terms and that acceptance is on record), you can't count on that change reaching work that was already running or that began right around the moment of applying.